**Side by side: the declined entry and the answering entry in `usage.iterations`**

With server-side fallback, a beta feature (header `server-side-fallback-2026-07-01`) of the Claude API and Claude Models on Google Cloud (Anthropic managed), a refused request is retried on another model. The response's `usage.iterations` array records each attempt. The table compares the two entries of one response in which `claude-fable-5` declined and a fallback model, written `FALLBACK_MODEL_ID`, answered.

| Field | First attempt | Fallback attempt |
| --- | --- | --- |
| `type` | `"message"` | `"fallback_message"` |
| `model` | `"claude-fable-5"` | `"FALLBACK_MODEL_ID"` |
| `input_tokens` | 535 | 412 |
| `output_tokens` | 0 | 264 |
| `cache_read_input_tokens` | 0 | 0 |
| `cache_creation_input_tokens` | 0 | 0 |

The input counts are separate figures, one for each model, and the two cache fields belong to each entry individually. The response's top-level `usage` shows 412 and 264, the right-hand column only, because it describes the attempt that produced the returned message.

Here `claude-fable-5` wrote nothing before declining. Had it written some text in a streamed request, that text would be counted on both sides of the table: in the left column under `output_tokens`, and again in the right column under `input_tokens`. That attempt would be billed, as any decline partway through output is.

The right column's `output_tokens` is the figure a developer can limit per fallback model. Setting `max_tokens` or `output_config.effort` on that model's entry in the request's `fallbacks` field restricts how much it writes.